Hana writes validation code for a finance team's spreadsheet automation, and wide sheets have to move sideways as well as up and down. She needs to know which values a mouse-wheel request can contain. In the Claude Messages API, that request is the `scroll` action of the computer toolset, and its input is `ComputerScrollInput`, which has four fields. `scroll_amount` is a number, the count of "clicks" of the scroll wheel. `scroll_direction` is a `ComputerScrollDirection`, which is one of `"up"`, `"down"`, `"left"` or `"right"`. The remaining two fields, `coordinate` and `text`, are optional and may also be null.

```json
{
  "scroll_amount": 5,
  "scroll_direction": "right",
  "coordinate": null,
  "text": null
}
```

Her validator should accept those two fields whether they are absent, null or filled in, and should reject any fifth direction.